A **Read-only** level on a GitHub repository in Claude Tag takes effect only where no other grant gives Claude write access to that repository. Several grants can apply to one channel, such as a repository picked for a place and a bundle that holds it. If any of them gives the repository at **Read and write**, or covers it through the **Every repository in** option, the repository remains writable in that channel.